A customer success manager spends her mornings moving between a chat window with Claude and her team's customer success (CS) system, copying account details back and forth. She wants Claude to work with that data itself. If her team runs Gainsight CS, the Claude marketplace has a listing for this purpose, called Gainsight (CS), at claude.com/marketplace/plugins/gainsight-cs. The listing describes a direct connection between Claude and Gainsight CS, and its tagline reads "Query, write back and automate with real-time CS data." Those three verbs cover asking questions of the data, sending changes back into Gainsight, and running workflows. To set it up, she opens the listing page and selects its "Add to Claude" button, which opens in a new tab.